Lena is a backend developer who has to match the people in her company's Claude analytics with the staff directory. She needs to know what identifies a person in the data.

The Claude platform's beta organization Analytics API represents a user in the organization with the `BetaAnalyticsUser` object, which has three fields:

```
type: "user"
id: string
email_address: string
```

`type` is the object type and is always `"user"`, so it tells her nothing about which person she is looking at. `id` is a tagged user identifier, such as `user_...`. `email_address` is the email address of the user. The object lists no name field, so Lena joins on `email_address`, which her directory also stores, and keeps `id` beside it as the identifier from the Analytics API.